`items.model.speed` is the inference speed mode of an agent returned by the `anthropic_beta_agents` data source in the Anthropic Terraform provider (public beta). Its available values are `"standard"`, the default, and `"fast"`, which provides significantly faster output token generation at premium pricing. Not all models support `fast`, and invalid combinations are rejected at create time.

```hcl
data "anthropic_beta_agents" "all" {}

output "first_speed" {
  value = data.anthropic_beta_agents.all.items[0].model.speed
}
```